Clear and direct wording, specificity, XML tags for structure, and examples are four techniques for writing prompts for Claude. Anyone who wants lessons on all four can take them on Claude Academy, inside the course "Claude with Google Cloud's Vertex AI". They are grouped between the evaluation and tool use modules, under the module title "Prompt engineering techniques".